A brand-new prototype for a bakery's custom-cake order form fails on its very first request. The developer installed the newest Anthropic SDK, pointed it at Claude Opus 4.6 (`global.anthropic.claude-opus-4-6-v1`) on Amazon Bedrock's `bedrock-runtime` endpoint, and received a 400 error, even though his AWS credentials check out.

The API version is a likely cause. The latest Anthropic SDK sends API version `2026-10-21` by default, and it does so for Bedrock traffic as well. Claude models numbered 4.6 or lower don't support `2026-10-21` on Bedrock, so requests to them that carry it can come back as a 400.

The fix is to install the last major SDK version from before `2026-10-21`. In Python, that is:

```bash
pip install -U "anthropic[bedrock]<2"
```

He should also pin that version wherever the project installs it, so a later install doesn't upgrade it.